When an embedded Zoom Phone widget won't finish signing in or won't place calls, several of the checks concern origins. The real runtime origin must be an exact match for the approved Smart Embed domain, the `origin` parameter should be domain-level where that is required with no path mismatch, and `postMessage` origin handling should be strict. The remaining checks are the event init sequence, Zoom client sign-in state and licensing prerequisites. This is the Smart Embed advice in "Forum-Derived Top Questions (Phone)", from the partner-built Zoom plugin for Claude.